**Are plugin usage stats visible only to Owners?**

*I assumed regular members couldn't see them, but a teammate quoted me a user count for one of our skills.*

Your teammate could have read it directly. Members on Claude Team and Enterprise plans see usage figures on a plugin's or skill's own page. When you open an item from the **Inventory** tab of **Plugins & skills** in **Organization settings**, you see **Users (30d)**, the distinct people who used it in the last 30 days, and **Activity (30d)**, the number of times it was used in that period. Those are the same figures members see when they open the item themselves. What **Inventory** adds is one view across all the items.